**Interview prep: model answers on Agent Skills for the Claude API**

*"Explain Agent Skills briefly."* They are organized folders of instructions, scripts and resources that extend Claude. A Messages API request lists them in its `container` parameter and must include the code execution tool.

*"A company wants every report to follow its own template. What would you suggest?"* A custom Agent Skill. Structuring notes and reports around company templates is one of the organizational uses, together with applying brand formatting to documents and running analytical procedures specific to the company.

*"Would your answer change for a freelancer?"* The feature stays the same and the content differs. One person might package a specialized data pipeline, a personal document template, or conventions for how code is generated or deployed.

*"Who decides when a listed Skill runs?"* The model does. With `claude-opus-5-6`, for example, each listed Skill's name and description arrive in the system prompt. The model loads and uses a Skill automatically when the request makes it relevant, and the full instructions are loaded only at the point they are needed.

*"The template is obsolete. What happens if you run this with the Python SDK?"*

```python
client = anthropic.Anthropic()

client.skills.delete(skill_id="skill_01AbCdEfGhIjKlMnOpQrStUv")
```

The custom Skill is removed and so is each of its versions. A strong answer adds the access warning: custom Skills belong to the whole workspace and aren't scoped to an end user, conversation or session. Any API key with access to that workspace can read, use and delete them, so Skills that must stay separate go in their own workspace.